**Q: Does Anthropic receive our search queries when we run Claude Desktop through a cloud provider?**

The answer depends on the provider. For Claude Desktop on third-party (3P) with Amazon Bedrock, Anthropic does not receive search queries in any of the web search options.

For Microsoft Foundry, the Anthropic API, Claude Platform on AWS, Claude Models on Google Cloud (Anthropic managed), or a gateway, the query counts as conversation content and falls under the data handling that applies to that provider. For provider-side search on Google Cloud's Agent Platform, consult [Google's web search page](https://docs.cloud.google.com/gemini-enterprise-agent-platform/models/partner-models/claude/web-search). In all cases, the query also goes to the search backend you configured.